The Greenhouse plugin for Claude lists these skills under "What's included" on its marketplace page: brand, candidate-debrief, candidate-status, configure, daily-brief and interview-week. The brand skill applies the Greenhouse look to visuals, and configure sets the plugin up. Two skills focus on a single candidate, namely candidate-debrief and candidate-status, while daily-brief builds a recruiter's morning brief and interview-week shows the next 7 days of interviews.